**`invalid_grant` on refresh. Relink the customer?**

Stop refreshing that customer first, and hold off on relinking. In Linked billing (Claude Platform OAuth beta), `invalid_grant` means that the refresh token can't be used now, and the response doesn't tell you the reason. There are three usual causes:

1. The customer's organization is suspended. The token works again afterward, so keep it and leave the customer linked.
2. Something is wrong on your side, such as an archived workspace. The sign is that all customers' refreshes got `invalid_grant` at the same time.
3. The token expired or was already used, the connection ended, or its workspace was archived. Here the customer has to be linked again.

Rule out the first two before you relink anyone.